Late in an afternoon deployment, a developer linking a manufacturing plant's maintenance logs to Claude Enterprise watches the certificate step stop with an error. She is installing an MCP tunnel on Docker Compose with a setup token, which an Owner supplies so the setup component can add its certificate authority to the tunnel. Her instinct is to wipe the `data/` folder and start clean.

The folder should stay. After a failure with the setup token option, keep `data/`, correct the setup error, and run the same command again from the deployment directory:

```bash
(
  printf 'Setup token: '; read -rs API_TOKEN; echo
  export API_TOKEN
  docker compose run --rm -T -e API_TOKEN setup </dev/null
)
```

She can tell that the run passed when the log ends with `init completed successfully`.